Some users of Daniel's recipe-planning MCP server log in successfully but haven't granted the permission that his tools need. He answers them with a generic error, and their clients resend the same call over and over.

MCP authorization has a specific answer for a token that is valid but lacks a scope, which is a named permission. The HTTP server should respond with `403 Forbidden` and an `insufficient_scope` challenge:

```http
HTTP/1.1 403 Forbidden
WWW-Authenticate: Bearer error="insufficient_scope",
                         scope="mcp:tools",
                         resource_metadata="https://your-server.com/.well-known/oauth-protected-resource/mcp"
```

The challenge tells the client which scope is needed and where the Protected Resource Metadata document lives. The MCP client should then start a step-up authorization flow, a new authorization request for more access. It asks for the scopes in the challenge together with the scopes it requested before, not the challenged ones alone. The client should also limit how often it retries.